# Code review: the `_meta` of a tool marked as a global entry point for an MCP App

A developer wants Claude to list their MCP App on the **Artifacts** page (claude.ai/artifacts), where people can open it without asking Claude. That requires marking a tool of a remote connector as a global entry point. The submitted tool appears like this in the server's `tools/list` result:

```json
{
  "name": "open_studio",
  "title": "Example Studio",
  "description": "Open Example Studio.",
  "inputSchema": { "type": "object" },
  "_meta": {
    "openai/ui": { "entrypoints": [{ "type": "global" }] }
  }
}
```

**Comment 1: the view is missing.** The `global` entry in `_meta["openai/ui"].entrypoints` is correct, but Claude also needs `_meta.ui.resourceUri`, and its value has to be a `ui://` resource. The corrected block is:

```json
"_meta": {
  "ui": { "resourceUri": "ui://example/home" },
  "openai/ui": { "entrypoints": [{ "type": "global" }] }
}
```

**Comment 2: visibility is fine as it stands.** Leaving out `_meta.ui.visibility` satisfies the rule. If someone adds that field later, it must contain `model`, because the app is listed only when Claude can call the marked tool.

**Comment 3: a mistake here fails silently.** Claude displays no error for an app that it doesn't list. After deploying, refresh the connector's tools list first (three-dot menu, **Refresh tools list**). If the app is still absent, go through the conditions on the tool, the connector, the user's account and the organization.

**Comment 4: keep the conversational path.** Correct metadata does not guarantee a listing, since an organization may not have access to entry points. The app should keep working without one, when a person asks Claude for it in a conversation.